The maker of a grant-writing workspace wants an "Attachments" sidebar in which a user sees what the current session has attached, opens an item, changes it, or takes it away. So far the app keeps its own list, which drifts out of date.

Claude Managed Agents (beta) exposes these attachments as session resources, with an endpoint for each sidebar action:

```
GET    /v1/sessions/{session_id}/resources                 # ListResources
GET    /v1/sessions/{session_id}/resources/{resource_id}   # GetResource
POST   /v1/sessions/{session_id}/resources/{resource_id}   # UpdateResource
DELETE /v1/sessions/{session_id}/resources/{resource_id}   # DeleteResource
```

ListResources fills the sidebar and GetResource fetches a single item. Updating uses `POST` on the item's path, and `DELETE` on the same path removes the resource from the session. In Python and TypeScript the matching methods on `client.beta.sessions.resources` are `list`, `retrieve`, `update` and `delete`. The SDK sends `anthropic-beta: managed-agents-2026-04-01` automatically; raw requests must set it.